A mechanical engineer at a pump manufacturer has just had a dozen versions of a housing generated and wants to compare them on weight and size without opening each file and copying numbers by hand. The design-space-explore skill in Anthropic's Claude for Manufacturing plugin handles that collection as Step 5 of its workflow. The skill creates variants, meaning copies of an existing Autodesk Fusion model with changed parameters, and Step 5 records what each one turned out to be. For every variant Claude captures the parameter values applied, the mass, the volume, the bounding box, and any other property the Fusion model computed. Those readings become the computed properties in the variant manifest, the per-variant record that the `trade-study-report` skill consumes.